**Q: We deploy self-hosted Claude Managed Agents with Argo CD. Anything to change there before a database restore?**

Yes: turn off its automated sync before you begin. Keeping agents paused through a restore depends on stopping components and changing settings by hand. With automated sync on, Argo CD can undo those changes and restart what you stopped. The same applies to any similar tool that manages your deployment.

Don't switch sync back on as soon as the database is restored. Two conditions must both hold first: everything is running again, and the tool's source matches what you actually deployed. Until then, leave automated sync off.